**Choosing who Inference hooks inspect**

Inference hooks, available only to Claude Enterprise organizations, send prompts and tool calls to an AI security server that the organization chooses and hold each one for an allow or deny verdict. By default no roles are excluded, so every governed request is inspected. The **Who is inspected** section of the Inference hooks settings page narrows that population, and the whole section sits behind one switch, **Limit by role**.

| Goal | Setting |
| --- | --- |
| Inspect everyone | Leave **Limit by role** off. |
| Inspect all but a few groups | Turn on **Limit by role**. **Inspect** starts on **Everyone except excluded roles**, and you pick the exclusions beneath it. |
| Try the feature on part of the organization | Turn on **Limit by role**, set **Inspect** to **Only selected roles**, and choose the roles in the dialog box. |

The second and third rows are alternatives. An organization uses either exclusions or selected roles, never both, so clear all excluded roles before moving to **Only selected roles**.

Coverage differs for traffic that has no person behind it. Under **Only selected roles**, requests made with API keys and Claude Tag conversations in Slack go uninspected. That setting inspects a member only when the member is set to **Custom roles** and is assigned one of the selected roles. Someone set to **User**, **Owner** or **Primary owner** is skipped even with a selected role assigned.

To return to the first row, turn **Limit by role** off. After you confirm, every excluded role is removed and **Only selected roles** is switched off.